Any control in Claude Enterprise depends on the membership list beneath it, so a stale list makes for an inaccurate control. One way to keep that list current without manual upkeep is to let Claude groups track the company directory, so that a team change recorded there shows up in Claude. The feature that does this is directory sync (SCIM), which automates group structure and provisioning; the benefit assumes the directory itself is already accurate.